How you fetch a Claude Enterprise (claude.ai) member through the Admin API depends on what you know about them. An email address, or a need for the whole list, points to `GET /v1/organizations/users`. A user ID points to `GET /v1/organizations/users/{user_id}`. Either read works with the `read:members` scope. Updating the person's role is a write, so the key needs `write:members` (plus `write:rbac_groups` when the new role is `managed`), and the request is `POST /v1/organizations/users/{user_id}`.